An audit script at a hotel-review aggregator is supposed to report every Claude credential the company has issued, grouped by workspace. The developer has been copying that list out by hand.

The Admin API on Claude Platform manages API keys at `/v1/organizations/api_keys`. In the Python SDK (releases from August 26, 2026 on), `client.beta.organization.api_keys` has two methods, `list` and `update`. The CLI spells the resource with a hyphen: `ant beta:organization:api-keys list|update`.

```python
for key in client.beta.organization.api_keys.list():
    print(key)
```

The grouping depends on the API version. On `2026-10-21`, key responses no longer include `workspace_id`, and no error says so. The script reads `scope` instead: `scope.workspace_id` holds the key's workspace ID, the Default Workspace included, and an all-workspaces key has `scope: {"type": "organization"}` with no `workspace_id`.